**`permission_policy` for `bash` and `edit` in `anthropic_beta_agents`**

`permission_policy` is the permission policy for tool execution on the `bash` and `edit` tool configs of `agent_toolset_20260401`, as returned by the `anthropic_beta_agents` data source in the Anthropic Terraform provider (public beta). It has three read-only nested attributes: `always_allow`, `always_ask` and `auto`. The schema lists no fields inside any of the three.

```text
items.tools.agent_toolset_20260401.configs.bash.permission_policy
  always_allow  (Attributes, no fields listed)
  always_ask    (Attributes, no fields listed)
  auto          (Attributes, no fields listed)
```

The `edit` config's `permission_policy` has the same three attributes.